**When every variant looks alike**

Matching results with and without a latency incentive can come from the task you chose. If a job offers a multi-agent Claude team no trade-off between being thorough and being quick, there is nothing for urgency to change. Choose work that has that tension before comparing the no-clock run, the run with a time-matters sentence and the run with a target on the clock line. These are the no clock, latency pressure and latency budget arms of the Claude Cookbook's latency multi-agent notebook, written in Python with `claude-fable-5-1` as its default model.